`code-simplifier` is the simplification and refactoring agent in Anthropic's PR Review Toolkit plugin. It analyzes code clarity and readability, unnecessary complexity and nesting, redundant code and abstractions, consistency with project standards, and overly compact or clever code. The plugin's README notes that it preserves functionality while improving code structure and maintainability. It is meant for use after writing or modifying code, after passing code review, or when code works but feels complex.